**Shared files and shared secrets between agents**

The files in the sandbox and the credentials in the vault are common to every agent in one Claude Managed Agents (beta) multiagent session. What differs between those agents is limited to tools and conversations. When a reader of untrusted text and an agent that changes records need firmer separation, have your application hand over nothing but fixed fields, an order ID for example. The structure for this is two sessions with separate environments and separate vaults.